After finishing the reminder notebook in the Claude Academy course "Claude with Amazon Bedrock", a dental office manager learning Python asked Claude to remind her about a supply order. The notebook showed a confirmation, yet no alert ever reached her phone or calendar.

Nothing is broken. The course's `set_reminder` tool, a Python function that Claude can ask the application to run, creates reminders only by printing output. It is not connected to any reminder service. In the course's example it prints the reminder "Go to the doctor appointment" for 2025-07-12T00:00:00.

The function could be extended to integrate with an actual reminder system, and that is the change she needs to make to receive real alerts. The `run_tool` routing function reaches it through this branch:

```python
elif tool_name == "set_reminder":
    return set_reminder(**tool_input)
```